Counting the messages on a page is an unreliable way to detect the end of a remote (cloud) session's transcript. The Compliance API, for Claude Enterprise organizations, can close a page early once the response hits its size limit, so a short page may be followed by more. Pages hold up to 100 messages by default, or up to 1,000 through `limit`, in oldest-first order unless `order=desc` reverses it. Under the `page`/`next_page` pagination scheme, the signal to stop is a `next_page` value of `null`.